# Porting Notes: Moving Managed Agents cURL Calls to Another HTTP Client

When cURL commands for Claude Managed Agents are rewritten for a different HTTP client, it is tempting to set one group of default headers for everything. The calls do not all share the same set, so check each kind against these notes.

**Listing agents and sessions.** `GET https://api.anthropic.com/v1/agents` and `GET https://api.anthropic.com/v1/sessions` use the four common Managed Agents headers: `x-api-key`, `anthropic-version: 2026-10-21`, the beta header `anthropic-beta: managed-agents-2026-04-01`, and `Content-Type: application/json`. A default header group fits these two.

**Uploading.** The upload is the call that differs most:

```bash
curl -X POST https://api.anthropic.com/v1/files \
  -H "x-api-key: $ANTHROPIC_API_KEY" \
  -H "anthropic-version: 2026-10-21" \
  -F "file=@path/to/file.txt"
```

`-F` sends a form, not JSON, and the form field is called `file`. Use the new client's form support, and leave out the `Content-Type: application/json` header that the common group contains.

**Downloading.** The bytes of a session file come from the `/content` path, and `-o` tells cURL to write them to disk:

```bash
curl "https://api.anthropic.com/v1/files/$FILE_ID/content" \
  -H "x-api-key: $ANTHROPIC_API_KEY" \
  -H "anthropic-version: 2026-10-21" \
  -o downloaded_file.txt
```

The ported version should likewise save the response body to a local file.

**The beta header on `/v1/files`.** Three calls use this path family, and all three send the API key and the version header. Just one of them adds the beta header.

| Call | `anthropic-beta: managed-agents-2026-04-01` |
|---|---|
| `POST /v1/files` | not sent |
| `GET /v1/files?scope_id=$SESSION_ID` | sent |
| `GET /v1/files/$FILE_ID/content` | not sent |

The middle row is the listing scoped to one Managed Agents session.